**Q: I'm new to Claude Code plugins. Has Anthropic published a worked example of an agent that handles deployments?**

Yes. Anthropic's claude-plugins-official repository on GitHub contains the plugin-dev plugin, and its plugin-structure skill comes with an advanced example: a sample plugin named `enterprise-devops`. Among the example files of that sample is `agents/orchestration/deployment-orchestrator.md`, which defines the Deployment Orchestrator Agent. Its opening line calls it a "Specialized agent for orchestrating complex deployments across multiple environments." The file sits in the `orchestration` subfolder of `agents/`, next to `rollback-manager.md`, and the sample's `plugin.json` manifest lists `./agents/orchestration` among its agent paths. The whole example is written out in `plugins/plugin-dev/skills/plugin-structure/examples/advanced-plugin.md`.